A gateway or framework that sits between an application and Claude sometimes adjusts each request according to the model ID. With Claude Sonnet 5.6, such a layer has to be on a release that knows the new ID, `claude-sonnet-5-6` on the Claude API. An older release might send settings that the model rejects. Sampling parameters (`temperature`, `top_p`, `top_k`) and thinking budgets are among the settings that can return a 400 error on Claude Sonnet 5.6.